A crossword-hint app wants to create a history row for each hint as soon as Claude begins answering, keyed by the message ID. The developer has been inventing temporary keys, assuming the real ID comes only at the end.

It comes first. A Claude Messages API stream (`"stream": true`) opens with `message_start`, which wraps a `Message` object:

```sse
event: message_start
data: {"type": "message_start", "message": {"id": "msg_1nZdL29xx5MUA1yADyHTEsnR8uuvGzszyY", "type": "message", "role": "assistant", "content": [], "model": "claude-opus-5-6", "stop_reason": null, "stop_sequence": null, "usage": {"input_tokens": 25, "output_tokens": 1}}}
```

The `id`, `role`, `model` and `usage` fields are filled in, so the row can be written immediately. The hint itself is not there yet, because `content` is `[]`. Both `stop_reason` and `stop_sequence` are `null` at this point, so the app should leave those columns to be filled from later events.